# Where to set `customHeadersHelper` for gateway sign-in

`customHeadersHelper` belongs in every managed settings file, macOS profile, or registry policy that sets the Claude apps gateway URL. Placed there, the key makes Claude Code (v2.1.341 or later) send the extra header printed by its script at sign-in. A `managed-settings.json` carrying it looks like this:

```json
{
  "forceLoginMethod": "gateway",
  "forceLoginGatewayUrl": "https://claude-gateway.internal.example.com",
  "parentSettingsBehavior": "merge",
  "customHeadersHelper": "/usr/local/bin/gateway-headers.sh"
}
```

The value is the path of the executable script on the developer machine.